**I'm working through a RAG exercise for the Claude API in a Python notebook and need embeddings. What do I have to install to call VoyageAI?**

Install the VoyageAI Python library, whose package name is `voyageai`. Run this in a notebook cell:

```bash
%pip install voyageai
```

Do this first, before setting up the client. Once it's installed, you can write `import voyageai` and create a client with `voyageai.Client()` to generate text embeddings, which are lists of numbers representing the meaning of text. You'll also need a separate VoyageAI account and an API key stored as `VOYAGE_API_KEY` in your `.env` file, since Anthropic doesn't currently provide embedding generation itself.